**I assumed a tool policy of "ask" only mattered for interactive use, and that our `claude -p` scripts would go ahead. Is that right?**

No, the scripts are affected. The **Built-in tool policy** field is on the **Capabilities** page of the Enterprise Admin Console, and Claude Code follows it while a developer is signed in to your organization. When an entry is set to `ask`, Claude Code asks the developer before each call that matches the entry. A script that runs `claude -p` has nobody to answer the question, so Claude Code refuses the call. If you saved `ask` entries with Claude Desktop users in mind, compare them with the tools that your developers' scripts use before you turn on sign-in from Claude Code.